Cloud platforms have a different first step for Enterprise Frontier Safeguards (EFS): a conversation with the account team, held before any user profile gets created. Claude Platform on AWS belongs in this group even though its name includes "Claude Platform". The path in which one user profile covers a whole application is meant for Claude Platform, so an organization on a cloud platform shouldn't begin following its profile creation steps without asking first.